When a key has the right prefix, `sk-ant-admin01-` or `sk-ant-api01-`, but Anthropic's Compliance API cannot authenticate it, the failure is not reported as a missing path. An expired, deactivated or unrecognized Console Admin API key or Compliance Access Key gets the same status whichever endpoint it calls: 401 Unauthorized. The bare 404 `Not found` points to a different credential problem, namely that no key was sent or that the key belongs to an unaccepted type.